A junior engineer reviewing a teammate's Zoom webinar integration sees a long list of colon-separated permission strings. Several look almost identical, and he wants to know how to read them.

The granular-scopes reference in the Zoom plugin of Anthropic's knowledge-work-plugins repository shows the pattern. These strings are granular OAuth scopes, and Zoom webinar scopes take the form `webinar:<action>:<resource>`, where the action is read, write, update or delete. Most webinar endpoints list three variants: a base scope, an `:admin` scope and a `:master` scope. Get a webinar registrant is an example:

```
webinar:read:registrant
webinar:read:registrant:admin
webinar:read:registrant:master
```

The near-duplicates in his list are variants of one scope that differ only in the suffix. The pattern holds for most webinar endpoints but not all, so he checks each endpoint's own rows.